Ambral is an AI-powered account management startup from Y Combinator's W25 batch, founded by Jack Stettner and Sam Brickman. It addresses a problem B2B companies face as they scale: the founder-level customer intimacy that drives early growth becomes impossible to maintain, and account managers routinely juggle 50 to 100 accounts at once. "We're trying to provide the experience of every customer having a one-to-one account manager," Stettner said.